Greater investment in renewable energy expansion and innovation is named as a potential result of cutting audit expenses by 99%. The nearer effect, in Anthropic's telling, is that the company concerned can allocate its resources more effectively. These savings came from automating internal safety audits with Claude on Google Cloud, and the company that recorded them is AES.